Gareth is an independent bookkeeper whose clients include a bakery, a plumbing firm and a yoga studio, each with separate books in QuickBooks Online. On a typical morning he jumps among all three, and he asks whether working in Claude would mean opening a fresh chat for every client.

According to its Claude marketplace listing, the Intuit QuickBooks plugin does not require that. The listing states: "Switch between companies in one conversation." A company here is one business's set of books in QuickBooks. In practice, Gareth could run the bakery's profit and loss report, switch to the plumbing firm to reconcile an account, and then move to the yoga studio, staying in the same Claude conversation throughout. The reports and reconciliation are also tasks that the listing attributes to the plugin.